**From an identity provider to Tunnels API tokens**

You may want an MCP tunnel's in-network software to authenticate to the Tunnels API with short-lived tokens minted from your identity provider. Have a registered OIDC issuer, a federation rule scoped `workspace:manage_tunnels`, that rule's service account in the tunnel's workspace, and permission to manage federation rules. This arrangement, set up during tunnel creation on top of Workload Identity Federation, is called programmatic access. MCP tunnels are in research preview on Claude Platform.